**I'm not a lawyer, and I want to log that a patent maintenance fee was paid. Will the ip-legal plugin simply record it?**

Not before a check. `/ip-legal:portfolio --update`, Mode 4 of the portfolio skill in Anthropic's claude-for-legal repository, has a consequential-action gate. Before recording a maintenance filing or fee payment, Claude is told to read `## Who's using this` in `~/.claude/plugins/config/claude-for-legal/ip-legal/CLAUDE.md`.

If the Role there is Non-lawyer, Claude asks whether you have confirmed the filing with the attorney or foreign associate who actually made it, or with USPTO TSDR, WIPO Madrid Monitor or the relevant registry. A yes lets the update proceed, while a no means the item is not recorded as filed yet.